The urgency-detection example in the listener-creator skill, from Anthropic's Email Agent Demo, sends the subject and the first 500 characters of the body to `context.callAgent()`. The result must contain a boolean `isUrgent` and a string `reason`. It uses `"haiku"`, which the skill calls fast and cost-effective.

```typescript
const analysis = await context.callAgent<{ isUrgent: boolean; reason: string }>({
  prompt: `Analyze if this email is urgent:
Subject: ${email.subject}
Body: ${email.body.substring(0, 500)}

Is this email urgent or time-sensitive? Consider context, not just keywords.`,
  schema: {
    type: "object",
    properties: {
      isUrgent: { type: "boolean" },
      reason: { type: "string" }
    },
    required: ["isUrgent", "reason"]
  },
  model: "haiku"
});
```